`zodOutputFormat()` is the helper in the Claude TypeScript SDK that lets a Zod schema define the format of Claude's response. It is imported from `@anthropic-ai/sdk/helpers/zod`. For JSON outputs, the structured outputs feature that makes a response follow a schema, wrap the Zod schema in the helper and hand the result to `client.messages.parse()` under `output_config.format`.

```typescript
import { z } from "zod";
import { zodOutputFormat } from "@anthropic-ai/sdk/helpers/zod";

const ContactInfoSchema = z.object({
  name: z.string(),
  email: z.string()
});

const client = new Anthropic();

const response = await client.messages.parse({
  model: "claude-opus-5-6",
  max_tokens: 1024,
  messages: [{ role: "user", content: "Extract the contact: John Smith (john@example.com)" }],
  output_config: { format: zodOutputFormat(ContactInfoSchema) }
});
```